Priya, a systems administrator at a university press, suspects that one of her organization's Claude Enterprise settings differs from what Anthropic advises. She doesn't know what it is set to now, what it ought to be, or which page holds it.

The security center answers all of that per control, meaning per setting that it reviews. With Security posture access, she opens her account menu in Claude, chooses "Organization settings," and selects "Security posture." Each control lists:

- its current value
- the recommended value, where one exists
- whether the control passed
- where to change the setting

Some controls have no recommended value, so Priya shouldn't expect one everywhere. The page itself is view-only, which means she follows the pointer and makes any edit on the setting's own page in Organization settings.